**My understanding is that `/market-trends` in Anthropic's research-agent demo just asks for a top-ten list of trend names. Correct?**

No, on both counts. The Emerging Trends part of the `/market-trends` slash command, found in the research-agent demo of anthropics/claude-agent-sdk-demos, requests the top 5-7 trends, and it wants more than a name for each. Every trend has to be examined through five points, which the command file lists as follows:

```markdown
### 2. Emerging Trends (Top 5-7)
For each trend:
- What is it?
- Why is it happening now?
- Who is driving it?
- What's the evidence?
- Projected impact
```

The prompt therefore asks for a description, the timing, the drivers, the supporting evidence and the expected effect of each trend.